A workshop facilitator preparing a session for librarians had one slide to show what people already tend to do well with Claude, so she could skip the basics her audience likely knew.

Anthropic's AI Fluency Index (February 2026) ranks 11 fluency behaviors by the share of 9,830 Claude.ai conversations that showed them. The six most common were:

- iterating and refining: 85.7%
- clarifying the goal before asking for help: 51.1%
- providing examples of what good looks like: 41.1%
- specifying the format and structure needed: 30%
- setting the interaction mode: 30%
- communicating tone and style preferences: 22.7%

Her slide can point out that only the top two appeared in more than half of conversations. Giving examples, naming a format, setting the interaction mode and describing tone were each present in a minority, so they may still deserve workshop time.